**I'm enabling `cma-egress` for self-hosted Claude Managed Agents on Docker Compose. I already use an extra Compose file, and I was about to write an `egress` section in `compose.config.yaml`. Any traps?**

Three. First, skip that `egress` section. The egress gateway's Compose file, `docker-compose.egress.yml`, sets the server's other `egress` settings, and the host list goes in `CMA_EGRESS__ALLOWED_HOSTNAMES` in `.env`.

Second, add your extra file to the `COMPOSE_FILE` line in `.env`, which starts as:

```bash
COMPOSE_FILE=docker-compose.yml:docker-compose.egress.yml
```

Third, check your shell. A `COMPOSE_FILE` variable set there wins over the one in `.env`, so unset it before you run `docker compose up --build -d`.